The Agility CMS MCP server, the connector that lets AI assistants act on Agility instances, gates destructive actions. Its Claude marketplace listing says publish and unpublish ask for explicit confirmation, and deletes require typing DELETE. One further protection depends on the client. Where the client supports MCP elicitation, the confirmation prompts render in the user's own UI, so the AI assistant can't satisfy them on its own.